**I pass a toolset instance in `tools` rather than a dict, so where does `cache_control` go? My guess is `configs`.**

The option you want is `tool_configs` in the Python SDK, or `toolConfigs` in the TypeScript SDK. It is a constructor option on both the browser and the computer toolset classes (both in beta), and it supplies fields for the toolset's `tools` entry, with `cache_control` being one such field. Despite the similar name, `configs` does a different job: it only sets which members, meaning the toolset's individual tools, are enabled. Supply `tool_configs` when you create the instance, since none of these options can be changed after construction.